A Claude Academy learner who agreed to be interviewed about checking Claude's outputs did not have those answers tied to anything else on record. Three links were left unmade: none to the learner's Academy account, none to progress in a course, and none to conversations held on Claude.ai. Nothing personally identifiable shows up in the resulting analysis either. These privacy conditions applied to Anthropic's study published in September 2026 as the Anthropic Education Report "How people check Claude's work".